**Q: Inside the sandbox my environment variable holds some meaningless string instead of the API key I stored in the vault. Did Claude Managed Agents corrupt it?**

Nothing is broken. An `environment_variable` credential (beta, header `managed-agents-2026-04-01`) puts only an opaque placeholder in the sandbox. When the agent makes an outbound request, the real secret replaces the placeholder at egress, as the request leaves, so the agent never sees the value.

Two limits apply. The mechanism works for clients that send the secret verbatim in the outbound request. It is also not yet supported with self-hosted sandboxes. There, you can get the same behavior by running your own proxy that replaces placeholder values with real secrets at egress.